**When data stays personal: anonymization, pseudonyms and inferred attributes in privacy triage**

The `use-case-triage` skill belongs to the privacy-legal plugin in Anthropic's claude-for-legal repository on GitHub. Its job is to sort a data processing activity into one of four classifications: PROCEED, PIA REQUIRED, DPIA MANDATORY or STOP. A PIA is a Privacy Impact Assessment, and DPIA MANDATORY covers the assessment that GDPR makes compulsory.

The skill names five edge cases that neither exempt an activity from triage nor earn it an automatic PROCEED. Four are phrases a requester might offer: "it's anonymized", "we already do something similar", "just a pilot" and "the vendor handles all the privacy". The fifth concerns inferred data and derived attributes. Two of the five, anonymization and inference, turn on whether the data in question is still personal data.

On anonymization, the skill refuses to take the label at face value. Its instruction to Claude is to ask how the data was anonymized and whether re-identification is realistically possible given the data set. It adds a firm statement of its own: "Pseudonymized data is still personal data under GDPR."

Inference raises the same question from the opposite side. An activity may generate new information about individuals, such as a behavioral score or a predicted preference. The skill directs Claude to treat such an inferred attribute as personal data for triage purposes. It cautions against letting the phrase "we're just computing a score" hide what the score actually represents.

Like every output of the plugin, the resulting classification is a draft for attorney review rather than a legal conclusion.